Pydantic is one of the generators that can factor an MCP tool's schemas into `$defs`. A Claude Managed Agents (beta) custom tool's `input_schema` rejects reference keywords such as `$ref` anywhere, so inline those schemas before declaring the tool. The first block shows the factored form, and the second shows the inlined form to declare.

```json
{
  "type": "object",
  "properties": { "item": { "$ref": "#/$defs/Item" } },
  "$defs": {
    "Item": { "type": "object", "properties": { "sku": { "type": "string" } } }
  }
}
```

```json
{
  "type": "object",
  "properties": {
    "item": { "type": "object", "properties": { "sku": { "type": "string" } } }
  }
}
```